Budgeting for an agent that processes permit renewals, a parking operator's engineer pencils in a monitor for every worker machine, reasoning that Claude needs something to look at.

The computer use tool on the Claude API (`computer_toolset_20260801`) works with a screen that exists in software. The computing environment for computer use includes a virtual display: an X11 display server that uses Xvfb. This server renders the desktop interface, and that rendering serves two purposes. Claude receives it as screenshots, and Claude controls it through mouse and keyboard actions.

When Claude requests `screenshot`, the operator's application captures the Xvfb display and returns the image in a `tool_result` block. When Claude requests `left_click` or `type`, the application performs the action on that same display. Anthropic's reference implementation runs the virtual display inside a Docker container along with the rest of the environment.